**One sandbox definition per agent, or can they share?**

*We're planning three agents on Claude Managed Agents: a report writer, a code reviewer and a data cleaner. I assumed the sandbox setup is baked into each agent, so I'd be writing it three times. True?*

The sandbox is defined separately, so once can be enough. Claude Managed Agents puts it in an environment config, which is reusable across agents. If your three agents need the same kind of sandbox, all of them can use one environment config while keeping their own agent configs for tools, skills, model and system prompt. Sharing the config doesn't mean sharing a container: Anthropic provisions a sandboxed container per session, meaning per run. With a `self_hosted` environment, tools run on your worker instead.